A tabletop game publisher's CI pipeline simply reruns the install command whenever a deployment of its rules-lookup agent fails. The developer wants the retry step to clean up properly and keep the evidence first.

With the Helm deployment of MCP tunnels (research preview on Claude Platform), the setup component runs as a pre-install hook Job. After a failure the Job stays in the cluster so that it can be inspected, and the pipeline should capture its logs first:

```bash
kubectl logs job/mcp-tunnel-setup -n mcp-tunnel
```

Helm doesn't manage hook resources, so the Job has to be deleted explicitly before another attempt. Uninstall the release, then remove the Job:

```bash
helm uninstall mcp-tunnel -n mcp-tunnel
kubectl -n mcp-tunnel delete job mcp-tunnel-setup
```

The retry can run once both commands have finished.